**Session-create `model` override and geography pins**

A `model` override supplied at session creation changes the model settings of a Claude Managed Agents (beta) agent for that session, and it is validated against the multiagent roster. If it alters a `model.inference_geo` pin (the inference geography) so that the coordinator and its roster members stop being all equal or all unset, session creation fails with a 400 validation error. A clean save of the agent earlier offers no protection, because the uniformity rule is applied at both moments.